A customer who brings their own storage to Claude Platform on AWS may need to know how long Anthropic's encrypted record of prompts, responses, and model reasoning is retained. The answer is up to 28 days after the request is sent. That record is Sealed Safety Data, one of the data categories in the Enterprise Frontier Safeguards beta, and the span is known as its retention period.